The `/cobrowse-token` endpoint is the route on an application's own authentication server that issues signed tokens for Zoom Cobrowse, Zoom's SDK for letting a support agent view a customer's browser. In the customer support co-browsing use case of the partner-built Zoom plugin (anthropics/knowledge-work-plugins), the agent portal calls it with a POST whose body carries `role: 2`, the value for an agent, along with a generated `userId`, the agent's name and the case ID. The response's `token` field is what the portal keeps.

```javascript
const response = await fetch("/cobrowse-token", {
  method: "POST",
  headers: { "Content-Type": "application/json" },
  body: JSON.stringify({
    role: 2,
    userId: "agent_" + Date.now(),
    userName: getAgentName(),
    caseId: caseId
  })
});

const { token } = await response.json();
```